**Supporting optional features outside the MCP core**

Some Model Context Protocol (MCP) functionality is optional and lives outside the core protocol; tasks, for example, moved into the official extension `io.modelcontextprotocol/tasks` in the 2026-07-28 specification revision. To support optional additions of this kind, the same revision gave the capability types of both parties a new field. That field is named `extensions`, and it was added to `ServerCapabilities` as well as `ClientCapabilities`.